**Q: I've got a scheduled task in Claude Code on the web. If a run starts fine and then falls over, will I hear about it? And will I get pinged for every single failure?**

You can be told, and usually just once. Claude Code 2.1.353 (December 18, 2026) improved scheduled task notifications in Claude Code on the web so that you can also be notified when a run starts but then fails. The notice usually comes one time until a run works again, so a string of failing runs normally doesn't produce a notification for each.

Usage limits are the exception: this notification doesn't cover a run that fails because of them.